**Exercises: predict the fast mode outcome in self-hosted Claude Managed Agents**

An agent asks for fast mode by setting `speed` to `"fast"` (`Speed` in C# and Go). The setting belongs on an agent only when the server accepts fast mode for the model and the inference provider serves the model in fast mode.

**1.** The provider is `anthropic`, and you save a Claude Opus 4.8 agent with `speed` set to `"fast"`.
*Answer:* The server refuses fast mode for Claude Opus 4.8, like the Claude API, so saving fails with `fast speed not supported for model`.

**2.** Same provider, Claude Opus 4.6.
*Answer:* The setting is accepted, but the model runs at standard speed. The models accepted by default for fast mode are Claude Fable 5.2, Claude Opus 5.5 and Claude Opus 5, on `anthropic` and on gateways using the `anthropic-messages` format.

**3.** The server accepts fast mode for a model that the provider doesn't serve fast.
*Answer:* The save succeeds, and turns can fail.

**4.** Existing fast agents remain after a provider switch that ends the server's acceptance of fast mode.
*Answer:* They continue at standard speed, without an error.

**5.** On `foundry`, someone sets `fast_supported` on `claude-opus-5-5`.
*Answer:* Every turn fails for agents requesting fast mode. Microsoft Foundry provides fast mode as its own model, on which all requests are fast and cost more than the standard price.

**6.** Repair case 5.
*Answer:* Remove the flag. Deploy `claude-opus-5-5-fast` under that name in Foundry, add it to the YAML settings file, and apply the change:

```yaml
models:
  settings:
    claude-opus-5-5-fast: {}
```

Then point each agent's model at `claude-opus-5-5-fast` with no `speed` field.